Every Thursday, the owner of a small bakery pulls the same numbers and assembles the same summary for her wholesale orders. She has done it by hand for years and could do it half asleep, which is why she wants it off her plate.

The `build-agent` skill in the Claude for Small Business plugin turns a task an owner keeps doing by hand into a named, reusable skill. It can learn the task in either of two ways: by watching her do it once, or by listening to her describe it. From there it works out what varies. The result is a workflow she can trigger by name or put on a schedule, so the Thursday chore no longer needs rebuilding each week.